An income statement with comparisons needs figures for the period being reported, figures to compare them against, and a way to group the accounts. If an ERP or data warehouse is connected, Claude is instructed to fetch all of this directly: the trial balance or income statement data, the prior-period, prior-year and budget/forecast data, and the account hierarchy and groupings. The instruction comes from the data-gathering step of the `financial-statements` skill in Anthropic's finance plugin, where the two systems are written as `~~erp` and `~~data warehouse`.